**Choosing a model for a translation agency on Azure**

Project managers at a translation agency download jobs from clients' web portals and upload finished files by hand. The agency's developer, whose Claude access is Microsoft Foundry (hosted on Azure), wants Claude to take over the clicking and must pick a model first.

The task stays inside webpages and means acting on them, which is what the browser use tool is for. Her application runs the browser, and the Messages API request declares the toolset:

```json
"tools": [{"type": "browser_toolset_20260801"}]
```

Azure-hosted Foundry lists seven models for it: Claude Opus 5.5, 5 and 4.8; Claude Sonnet 5.6, 5.5 and 5; and Claude Haiku 5.5. All belong to the Opus, Sonnet and Haiku families. Fable models, Mythos models and Claude Opus 5.6 are not listed there. Portal content is untrusted input, and Claude's actions there can have real effects.